**Troubleshooting: Validate Plugin Marketplace Repository responses**

This entry covers `POST /v1/organizations/plugin_marketplaces/validate_repository` in the Plugins API, which checks whether a marketplace in a public GitHub repository would synchronize into claude.ai. The API is for Claude Enterprise organizations without HIPAA readiness enabled, and not for Claude Platform (Claude Console) organizations.

**HTTP 400: look at `repository_url` first.** It has to be an `https://` address on github.com that names exactly `owner/repo`, optionally followed by `.git` or `/`. The request is refused if the URL exceeds 2,048 characters, uses a different scheme or host, specifies a port other than 443 or 80, or includes credentials. A link to a folder inside the repository fails because it names more than `owner/repo`.

**HTTP 400 with a good URL: look at `ref`.** Refused values are the empty string, anything longer than 255 characters, anything containing `..`, and anything with a character outside ASCII letters, digits, `.`, `_`, `-`, `+` and `/`.

**A report with `valid: false` for a repository you expected to pass.** A missing repository, a private repository, or a branch or commit that does not exist is reported and not refused. A `ref` that passes the format rules and is not a 40-character SHA is treated as a branch name, so a misspelled branch ends up here and not in a 400.

**HTTP 403.** Read `error.details.error_code` in the response body. This endpoint can return `sandbox_egress_restricted` there. The general HTTP errors that apply to any method can occur as well.

**No version header.** Sending `anthropic-beta: ce-plugins-2026-09-01` is allowed but not needed. A request that lacks it is required to carry `anthropic-version`.